**The allowlist form of `mcp_toolset`**

`default_config` with `enabled` set to `false` turns an `mcp_toolset` into an allowlist in Claude Managed Agents (beta). Only the Model Context Protocol (MCP) tools that `configs` explicitly enables are available:

```json
{
  "type": "mcp_toolset",
  "mcp_server_name": "github",
  "default_config": { "enabled": false },
  "configs": [
    { "name": "get_issue", "enabled": true },
    { "name": "list_issues", "enabled": true },
    { "name": "add_issue_comment", "enabled": true }
  ]
}
```

It suits an agent that uses a handful of a server's many tools. It also holds back tools that the server operator adds until you have reviewed them.